**What the Brightflag plugin for Claude does**

The Brightflag plugin, listed in the Claude marketplace, connects Claude to Brightflag, an Enterprise Legal Management platform. Once connected, users can interact with three kinds of data within Claude: matter data, vendor data and spend data. A matter here means a legal matter. The listing states the purpose in one line: "Connect to Brightflag to interact with matter, vendor and spend data within Claude." It also carries an "Add to Claude" link and names 18 tools.